**Can Claude Tag answer questions from our Notion docs?**

*Our team keeps nearly everything in Notion. When someone mentions @Claude in a channel, can it look things up there instead of guessing?*

Yes, once an admin connects Notion to Claude Tag. The Notion connector lets Claude read and search your Notion workspace, so it can ground its answers in that content. This works in any channel where the connector is on. What Claude can see is limited to the pages and databases you share with the internal integration you create in Notion, because nothing is reachable until it has been shared. Pair the connector with the Notion plugin from Anthropic's plugin marketplace so Claude knows how to call the API.